**Q: A colleague warned me that sending a cease-and-desist letter can get us sued in a court the other side picks. Does Anthropic's ip-legal skill agree?**

It does. The cease-desist skill in the claude-for-legal repository describes a cease-and-desist letter as asserting a legal right and demanding that someone stop doing something, and it calls sending one a first step toward litigation. According to the skill, recipients can file a declaratory judgment action in a forum of their choosing, and assertions that are overbroad or made in bad faith can be used against the sender. Being on the receiving end has consequences too: the skill says receiving such a letter "starts a clock and forces a decision."